**Q: We have Claude deployed in Microsoft Foundry and want staff to sign in to the Office add-in with their Entra accounts, no API key. Will the setup wizard give me that out of the box?**

A: Not by itself. On the Foundry direct path of Claude for M365, `/claude-for-msft-365-install:setup` captures two values, `azure_resource_name` (your Foundry resource name) and `azure_api_key` (the resource API key), then generates the add-in manifest. It provisions no cloud resources, so your Microsoft Foundry resource with at least one deployed Claude model must already exist.

Keyless sign-in, where the add-in authenticates with each user's Microsoft Entra ID token instead of the resource API key, is supported on Foundry direct. You enable it by adding further parameters to the manifest the wizard generated.